A developer of a novel-writing companion wants Claude to keep character sheets between sessions. He is sketching his own set of file operations and is unsure which ones his backend must handle.

The Claude API memory tool already defines them. This client-side tool lets Claude keep files that persist across conversations, and it operates on files in a `/memories` directory. It supports six commands:

- `view`
- `create`
- `str_replace`
- `insert`
- `delete`
- `rename`

For the companion, Claude might use `create` for a new character's sheet, `view` to consult it later, `str_replace` to correct a hometown, `insert` to add a plot note, `rename` when the character's name changes, and `delete` when she is cut. His implementation handles these commands against storage he controls.